**From a request to a paid order**

A US user on a Pro or Max plan tells Claude Duet (a research preview) that the office printer needs more ink. Claude Duet locates the product and comes back for approval. The user then opens app.link.com or the Link mobile app, signs in or creates an account, and approves the Spend Request, which is the request that must be approved before payment. Only afterward does Claude Duet check out with a one-time card. This is how a payment works through Link, Stripe's wallet, which needs a US payment method.